# Event Listeners in the Zoom Meeting SDK for Linux

An event listener is a C++ class that implements an SDK interface and receives calls when something happens. The Meeting SDK Linux reference in the partner-built Zoom plugin (anthropics/knowledge-work-plugins) shows three. Each takes function pointers in its constructor and invokes them from selected methods.

**Authentication.** `AuthServiceEventListener` implements `IAuthServiceEvent`, declared in `auth_service_interface.h`. Its completion callback runs only on success:

```cpp
void onAuthenticationReturn(AuthResult ret) override {
    if (ret == AUTHRET_SUCCESS && onAuthComplete) {
        onAuthComplete();
    }
}
```

The methods `onLoginReturnWithReason`, `onLogout`, `onZoomIdentityExpired` and `onZoomAuthIdentityExpired` have empty bodies.

**Meeting status.** `MeetingServiceEventListener` implements `IMeetingServiceEvent` from `meeting_service_interface.h`. Its `onMeetingStatusChanged(MeetingStatus status, int iResult)` maps three statuses to three callbacks:

| Status | Callback |
|---|---|
| `MEETING_STATUS_CONNECTING` | joined |
| `MEETING_STATUS_INMEETING` | in-meeting |
| `MEETING_STATUS_ENDED` | ended |

Four more overrides in that class do nothing: `onMeetingStatisticsWarningNotification`, `onMeetingParameterNotification`, `onSuspendParticipantsActivities` and `onAICompanionActiveChangeNotice(bool isActive)`.

**Participants.** `MeetingParticipantsCtrlEventListener` implements `IMeetingParticipantsCtrlEvent`, found in `meeting_service_components/meeting_participants_ctrl_interface.h`. The host callback fires from `onHostChangeNotification(unsigned int userId)`. The co-host callback fires from `onCoHostChangeNotification(unsigned int userId, bool isCoHost)` only when `isCoHost` is true. Left empty are `onUserJoin`, `onUserLeft` and `onLowOrRaiseHandStatusChanged`.

The reference's compilation tips explain the empty bodies. SDK listener interfaces have many pure virtual methods, and all of them must be implemented, even with empty bodies, or the compiler reports "invalid new-expression of abstract class type". Methods and types may vary by SDK version, so the SDK headers should be checked.